**Q: No leads match the filter. What does lead-triage do?**

Claude is instructed to explain why nothing matched and to offer to check which lifecycle stages are in use. The lead-triage skill in Anthropic's Small Business plugin adds an explicit prohibition for this case: "do not fabricate a list." The filter in question selects HubSpot contacts at lifecycle stage `Lead` or `MQL` whose lead status is not `Unqualified`.

A related case is handled differently. When the pull returns zero contacts of any lifecycle stage, the skill treats the portal as empty. Claude then says so in one line, offers HubSpot's own setup or a pasted or uploaded list, and does not diagnose lifecycle stages.